**Do I have to hook my MCP server up to a full chat app just to see what messages my prompt template produces?**

No. The Prompts tab of the MCP Inspector web client does this directly, and it is the fastest way to confirm that a prompt produces what you intended. The tab appears when the connected server has the `prompts` capability.

It lists the server's prompt templates along with their arguments. Supply values for the arguments and the Inspector renders the messages generated from them. To get there with a stdio server, start the web client, which is the Inspector's default mode, and open the URL it prints:

```bash
npx @modelcontextprotocol/inspector node build/index.js
```